**Why the last response understates a question's thinking**

Reading usage from only the final response misses tokens spent earlier on the same question. A Claude API agent that calls tools sends a new request after every round of tool results, and each response reports its own counts. To learn what a question took, reset two counters when the question is asked, then add `response.usage.output_tokens` to one and `response.usage.output_tokens_details.thinking_tokens` (when the details exist) to the other on every pass. Print the sums when the loop ends. The group of requests being totaled is one assistant turn.